**Q: macOS 27.1. Claude Code wants Accessibility permission for computer use. Can't find it in System Settings. Where is it?**

Look for **Device Control and Data Access**. On macOS 27.0 to 27.2, that is the System Settings entry for the Accessibility permission that computer use in the Claude Code CLI needs. Computer use is the feature that lets Claude operate apps on your Mac, and this permission is the one that lets it click, type, and scroll.

You also need Screen Recording, which lets Claude see your screen. Once both are granted, select **Try again** in the Claude Code prompt, and be ready to restart Claude Code if macOS requires it. The **Device Control and Data Access** name applies only to 27.0 through 27.2. macOS 27.3 and later use **System & App Protection Override**.